**Thumbs up/down feedback in Anthropic's commercial products**

Thumbs up/down feedback is one of the mechanisms for explicitly reporting materials to Anthropic. When a user of a commercial offering, such as Claude for Work (Team and Enterprise plans), the Console or the Anthropic API, reports materials this way, Anthropic may use them to train its models. The same permission arises when the user otherwise explicitly opts in to training. This is an exception to Anthropic's general commitment not to train on commercial chats or coding sessions outside the Development Partner Program.